Canto, a maker of digital asset management software, now runs agents in five areas of work, according to Anthropic's customer story about the company's use of Claude. The areas are go-to-market (GTM) motions, support tickets, code review, QA, and manual finance work. The story reports that this is adding 5 points of cash EBITDA (earnings before interest, taxes, depreciation, and amortization) in 2026.